**Once an agent hands work off to a background script, is my application blind to it? I thought only the person with shell access to the server could see what a run was doing.**

No, a client of Claude Managed Agents can follow a workflow run's states and events. A workflow run is the background execution of a script that an agent writes to start many agents and combine their results, part of the dynamic workflows beta.

Server access gives an operator of a self-hosted deployment something else: the `cma-server sched` command. Its `runs` subcommand lists the open runs so that you can find the session ID and run ID, and `end-run <session-id> <run-id>` ends one. A run ended that way can't be resumed.